A developer who needs to list, add, fetch, update or delete Zoom Phone provision templates works with two paths. Listing and adding use the collection path, and the remaining three actions address one template by its `templateId`. The Phone reference in the Zoom plugin of Anthropic's knowledge-work-plugins repository groups these Zoom Phone API operations under the Provision Templates tag.

```
GET    /phone/provision_templates                listAccountProvisionTemplate
POST   /phone/provision_templates                addProvisionTemplate
GET    /phone/provision_templates/{templateId}   GetProvisionTemplate
PATCH  /phone/provision_templates/{templateId}   updateProvisionTemplate
DELETE /phone/provision_templates/{templateId}   deleteProvisionTemplate
```